**Zoom Team Chat OAuth: failures before the first token**

The Zoom plugin, a partner-built Claude plugin in Anthropic's knowledge-work-plugins repository, includes a troubleshooting guide for OAuth problems with the Zoom Team Chat API. OAuth is the flow in which a user authorizes an app, Zoom sends the user back to the app's redirect URL with a `code`, and the app trades that code for a token. Two of the guide's symptoms belong to this opening stretch, when the app has not yet obtained anything it can use.

The first is an "Invalid redirect" error, also described as a redirect mismatch. The guide's remedy is exactness: the redirect URL sent in the token exchange has to be identical to the one configured in the Zoom Marketplace. Under the same symptom, the guide warns against confusing Zoom's two OAuth endpoints, which do different jobs:

```
authorize:       https://zoom.us/oauth/authorize
token exchange:  https://zoom.us/oauth/token
```

The second symptom is quieter. The callback, meaning the request that arrives at the app's redirect route, succeeds, yet the app holds no token. Here the guide lists three things to verify. The callback route must really exchange the `code` on the server side. The `state` value must be validated and must not have expired. Finally, the token must be saved in the place where the user interface looks for it, which may be a session, a database, or local storage in the case of a demo.

The two symptoms differ in how they show themselves. A redirect mismatch produces an error message, while the missing token appears only as an absence after a callback that looked fine.